Marcus, a contractor, starts signing in through his client's Claude apps gateway, reaches the approval page in the browser, and realizes he launched it from the wrong terminal. He wants to refuse the sign-in and free that terminal. Meanwhile the administrator who runs the gateway worries about a certificate lapsing unnoticed.

Claude Code 2.1.290 has something for each of them. It added a Deny button to the gateway's sign-in approval page. Pressing Deny ends the pending sign-in, so the waiting terminal stops within seconds.

For the administrator, the same release made the Claude apps gateway log a warning during the last 30 days before the certificate it presents to the identity provider expires. The warning goes to the gateway's log, so that is where she watches for it.